"Streamlined commerce management" is the purpose that a Claude marketplace listing gives for running business tasks through Claude's natural language interface. The tasks it names are handling point-of-sale operations, generating financial reports, and managing business operations. A request for a financial report, for example, would be put to Claude in plain language. The plugin that the listing credits with these abilities is Square.